A bad write to an IP allowlist can block an organization's users, so a system calling the Claude Admin API (beta) should confirm a way back in before its first write. When a read shows `enforcement` as `{ "type": "disabled" }`, the allowlist is off. When `enforcement.type` is `enabled`, the allowlist is on, and the object to inspect, with a value such as `{ "type": "any_address" }`, is `enforcement.admin_access`.